`stopReason` and `stopDetails` are tested together in the Anthropic PHP SDK's pattern for inspecting a refusal from the Claude API. The first test confirms that `stopReason` is exactly `'refusal'`. The second confirms that `stopDetails`, the structured object describing the refusal, is not null. Only after both pass does the code read `category` and `explanation`.

```php
if ($message->stopReason === 'refusal' && $message->stopDetails !== null) {
    echo "Category: " . $message->stopDetails->category . "\n";
    echo "Explanation: " . $message->stopDetails->explanation . "\n";
}
```